Enhanced site navigation is the Claude in Chrome capability that gives Claude built-in knowledge of how to navigate popular platforms, including Slack, Google Calendar, Gmail, Google Docs, and GitHub. Because of it, simple commands like "schedule a meeting" or "update the doc" work without detailed step-by-step instructions. Claude in Chrome is a browser extension for Google Chrome, available on paid Claude plans.